`settings-hipaa.json`, the HIPAA settings example in `examples/settings` of the anthropics/claude-code repository, favors a working developer setup over the tightest possible one. Its README, `README-hipaa.md`, lists optional changes that tighten it. One is lowering `cleanupPeriodDays`, the retention period for local session data, from the shipped 30 days to a value such as `7`. Another is emptying `sandbox.network.allowedDomains`, which leaves sandboxed commands with no reachable host. After that second change, package installs and `git` commands against the organization's Git host fail inside the sandbox.